# The MCP Financial Services Interest Group

Within the Model Context Protocol (MCP) community, the Financial Services Interest Group (FSIG) is the Interest Group where participants from regulated financial institutions meet. Its purpose has three parts: finding the MCP adoption and interoperability problems that institutions share, exchanging implementation experience, and connecting those needs to protocol capabilities and community work that already exist. Two Facilitators lead it for the initial term, Sambhav Kothari of Bloomberg (GitHub @sambhav) and Peder Holdgaard Pedersen of Saxo Bank (GitHub @PederHP).

FSIG follows a default order of work. It first asks how existing MCP primitives and publicly shareable industry patterns address a problem. Any protocol gap that remains unresolved after that step goes to the appropriate Working Group (WG), the kind of MCP group that holds delegated technical decision-making and delivery for its scope.

Some gaps have no WG to receive them. If the problem is widely acknowledged, broadly relevant and has a clear potential deliverable, FSIG helps incubate a new WG. It gathers interest from other Interest Groups and the wider community, finds potential contributors, and assembles a clear problem statement. The proposal then proceeds under MCP group governance and the group formation rules.

The group is allowed to do more than describe problems. It may discuss and recommend potential solutions, and it may collaborate with relevant WGs on prototypes, including exploratory finance-specific extensions. Such prototypes test feasibility and clarify requirements. They do not make FSIG the default owner of standards-track deliverables.